Months ago, Diego copied a colleague's shell setup, which sets `DO_NOT_TRACK`. Today his phone's link to the coding session on his laptop ends, and Claude Code shows `Trusted devices now required — run /remote-control to start a new session`. He is about to type the command right away.

One check comes first. Remote Control, the Claude Code feature that connects a phone or browser to a session on a local machine, has a requirement concerning two variables:

```text
DISABLE_TELEMETRY
DO_NOT_TRACK
```

Anyone who has set either one should look up that Remote Control requirement in the Claude Code documentation before starting a new session after this message. Diego's local session keeps running without Remote Control while he does so. Afterward he runs `/remote-control` at the Claude Code prompt and opens the new session from his phone.